**Q: I keep hearing that business leaders are upbeat about AI agents. Am I right that almost nobody in the 2026 State of AI Agents Report was negative about them?**

Yes, within the group that was asked. The 2026 State of AI Agents Report on claude.com posed the question "How optimistic are you about the role AI agents will play at your organization in 2026?" to decision makers at director level or above who use only off-the-shelf AI agents. Of these, 54% were very optimistic and 42% were somewhat optimistic. The remaining answers, which were neutral, somewhat pessimistic and "too early to say," each drew 1%. The figures describe that specific set of director+ respondents using only off-the-shelf agents, not every person or organization surveyed for the report.